A credit union's operations head, Daniel, is happy for an agent to clear routine payments. For large transfers, deposits kept just under a reporting threshold, or cases where the agent is only fairly sure, he wants a colleague to make the call with the agent's view in hand.

The Claude Cookbook's fraud review agent on Claude Managed Agents provides a custom tool called `escalate`, which sends a risky case to a human reviewer for the final decision. It is meant for medium-confidence, high-value, structuring or fraud-ring cases. The Python schema requires three fields:

```python
"required": ["transaction_id", "recommended_decision", "reason"],
```

`recommended_decision` is either `approve` or `reject`, `reason` is a string, and a numeric `confidence` is optional. The tool has no data handler: the gate loop routes it to the human resolver, and the session sits idle server-side through `requires_action` until a response arrives.